**`claude plugin init <name>`**

`claude plugin init <name>` is a Claude Code command that scaffolds a new plugin, placing it in `.claude/skills`. It was added in Claude Code 2.1.157 on May 29, 2026. The same version started loading any plugin found in a `.claude/skills` directory automatically, with no marketplace required, so a plugin created by the command landed in a location that Claude Code loaded on its own.

```bash
claude plugin init <name>
```